"Which identifier do I put in the request?" asks a contractor automating a golf course's tee-time software, a desktop application that staff drive with mouse and keyboard. She has seen two different dated names in colleagues' projects and assumes that one must be wrong for her model.

Her goal calls for computer use, and Claude Sonnet 5 supports it under both names:

```text
computer_toolset_20260801
computer_20251124
```

The first, `computer_toolset_20260801`, is a toolset. The second, `computer_20251124`, is a tool version. Either is a supported way to get computer use on Claude Sonnet 5, so neither colleague made a mistake, provided the string is copied exactly.

A third name looks similar but is a different tool. `browser_toolset_20260801` is the browser use tool, which Claude Sonnet 5 also supports for tasks inside webpages. The tee-time program is a desktop application, so the computer use identifiers are the relevant ones.